A sales-assistant product shows users a green "Connected" badge as soon as their token is saved. Later, a customer who mistyped the token reports that the agent ran to the end but never touched their CRM.

The badge rests on a wrong assumption about Claude Managed Agents vaults (beta), which hold end users' credentials for sessions to reference by ID. A successful `client.beta.vaults.credentials.create` call in the Python SDK means the credential was stored as provided. Nothing validates it until session runtime.

A bad credential then shows up during the session as an authentication error or a downstream error. That error is emitted, but it does not block the session, which carries on. The developer should label the saved state as unverified and watch for errors emitted during the session, since a session that keeps running is no proof that the token worked.